**Q: Our workflows need to call outside services and sometimes run a bit of Python. I believe the CrowdStrike Falcon Fusion plugin covers both. Correct?**

Correct on both counts. The CrowdStrike Falcon Fusion plugin in the Claude marketplace handles HTTP actions that call external APIs, and its listing names VirusTotal, Slack and PagerDuty as examples. Those HTTP actions use credential config references. The plugin also handles inline Python scripts, which run directly in the workflow engine. The listing groups both under "adjacent concerns" that the plugin handles in addition to authoring, importing, releasing and executing Falcon Fusion workflows.